A cybersecurity newsletter has Claude summarize old incident write-ups. In its interactive tool, the developer sets an option so that the server handles a refused request by falling back. Copied into the bulk archive job, the same request body is rejected as invalid.

The cause is `fallbacks`, the Messages API parameter for server-side fallback. Server-side fallback doesn't apply to the Message Batches API, and a batched request that includes `fallbacks` returns a validation error.

The fix has two parts. First, the developer removes `fallbacks` from every request bound for the batch. Second, the newsletter's own code deals with refusals: once processing has ended and results are retrieved, any refused request has to be retried, since nothing falls back on the server during batch processing. The interactive tool's Messages API calls are separate and need no such change.